Picture a TypeScript app that upgrades `@anthropic-ai/sdk` to 1.0.0 for Claude API version `2026-10-21` and leaves `@anthropic-ai/vertex-sdk` on a pre-v1 release. That release requires an SDK version below 1, so the package manager installs an older `@anthropic-ai/sdk` next to the new one. The same happens with `@anthropic-ai/bedrock-sdk`, `@anthropic-ai/foundry-sdk`, `@anthropic-ai/aws-sdk` and `@anthropic-ai/google-cloud-sdk`. Upgrading these packages to v1, which needs SDK v1, in the same change prevents the duplicate. An app calling Claude 4.6 or lower models on Amazon Bedrock keeps its existing SDK version for those calls.